**Q: Finance wants to know what happens to our per-token rates if we leave Claude Fable 5 for Claude Fable 5.2. We lean on prompt caching a lot.**

All three rates below go down. Prices are in USD per million tokens:

| Token type | Claude Fable 5 | Claude Fable 5.2 |
|---|---|---|
| Input | $10 | $8 |
| Output | $50 | $40 |
| Prompt cache reads | $1 | $0.20 |

The cache read rate falls the furthest in proportion: Claude Fable 5.2 charges one fifth of what Claude Fable 5 does. As an example, 100 million cache read tokens cost $20 on Claude Fable 5.2 and $100 on Claude Fable 5. Cache read prices differ by model, so use these figures only for these two models. Re-baseline your actual cost after the move.